**`/loop` wakeups in Claude Code**

The `/loop` command in Claude Code was improved in two ways in version 2.1.113 (April 17, 2026), both concerning wakeups, the moments when Claude resumes the loop. Pressing Esc began cancelling pending wakeups. For clarity, each wakeup also began displaying with this text:

```
Claude resuming /loop wakeup
```